Sandbox containers on the self-hosted Claude Managed Agents Docker Compose stack don't last for a whole session. Each one exits about a minute after a turn ends, and the session's next message starts a new container. You can list the current ones with this command:

```bash
docker ps --filter label=cma-server.sandbox
```

If nothing appears, have the agent run `hostname` once more and repeat the listing while it is replying.